**`BetaAnalyticsArtifactGroupBy` (Claude API, beta organization Analytics)**

`BetaAnalyticsArtifactGroupBy` names a dimension to group artifact activity by in the Claude API's beta organization Analytics API. Its values are `"product"`, `"rbac_group_id"` and `"user_id"`. When `group_by[]=` is set to one of them, each row of artifact activity is further split by the flat group keys, and the counts are scoped to that cut.

```
BetaAnalyticsArtifactGroupBy = "product" or "rbac_group_id" or "user_id"

group_by[]=product
```